**Q: So Claude Cowork does Travis Bryant's whole weekly forecast at Anthropic, commentary included, and he just forwards it?**

No, the commentary is his. Bryant, Anthropic's Head of US Mid-Market GTM (go-to-market), has a scheduled Claude Cowork skill build a single-page web report in the exact format Anthropic's sales leadership wants: top-line metrics, top deals, movers and decliners, and the forecast snapshot rolled up from each first-line manager. He doesn't need to forward it either, because the skill deploys the page to an internally shared link before Monday's forecast call. His Monday job is to add commentary. He sums up the division of labor this way: "Claude builds the what; I do the why."